The Salesforce connector is an optional addition when setting up contract to ledger extraction in Claude Cowork, the finance workflow that pulls ASC 606 revenue recognition fields out of executed contracts. With it connected, Claude can cross-check the deal terms against what the Salesforce opportunity record says was sold. The extraction workflow does not require it.